Aisha, an infrastructure engineer, has two questions about working with an AI coding tool. She doesn't know what takes up the space the tool has to work with, and she isn't sure which model to choose, or how much effort to ask for, on a given job.

Both questions come up in the "manage your context" step of Anthropic's Claude Code Level 1 workshop, "From Ticket to Pull Request." Attendees look at what fills Claude Code's context window. They also pick the right model and the right effort level for the work in front of them. The step follows setting up a CLAUDE.md and comes before planning the change, so Aisha would make these choices with a real ticket on a fintech merchant console waiting to be built.